**Installing an exact plugin version in Claude Code**

For a marketplace entry to install an exact version of a plugin, Claude Code added support for pinning plugins to specific git commit SHAs. Finding a plugin that is already installed got its own improvement: typing in the installed plugins list filters it by name or description. Both capabilities were introduced in Claude Code 2.1.14.